**Design note: revising an old Claude Code setup guide**

*Context.* Our team's setup guide for Claude Code was written in May 2025. Several June 2025 releases changed where configuration lived and how sign-in could be set up, so four parts of the guide need review.

*Permissions.* The guide tells people to run `/allowed-tools` and to keep `allowedTools` and `ignorePatterns` in `.claude.json`. Claude Code 1.0.7 (June 2, 2025) renamed that command to `/permissions` and migrated both keys to `settings.json`. It also deprecated the `claude config` commands in favor of editing `settings.json`. The revised guide names `/permissions`, points to `settings.json` and drops the `claude config` steps.

*Configuration directory.* Two environment variables matter here. Version 1.0.6 (June 2, 2025) made Claude Code respect `CLAUDE_CONFIG_DIR` everywhere. Version 1.0.28 (June 24, 2025) added `XDG_CONFIG_HOME` support for the configuration directory. The guide lists the version beside each variable, since a machine on 1.0.25 had the first change without the second.

*Login.* New teammates asked whether the login selection screen could be skipped. The `forceLoginMethod` setting, added in 1.0.32 (June 24, 2025), was introduced to bypass that screen.

*Proxy header.* One paragraph relies on `ANTHROPIC_AUTH_TOKEN` to set the `Proxy-Authorization` header. Version 1.0.37 (June 30, 2025) removed the ability to set that header through `ANTHROPIC_AUTH_TOKEN`, and it removed the same ability from `apiKeyHelper`. Switching from one to the other is therefore no fix, and the paragraph is deleted.